**`P0` through `P3` (MCP SDK priority labels)**

`P0`, `P1`, `P2` and `P3` are the four priority labels in Model Context Protocol (MCP) SDK repositories. A priority label is applied only if the issue is actionable. `P0` is critical, covering core functionality failures or high-severity security. `P1` is a significant bug affecting many users, `P2` covers moderate issues and valuable feature requests, and `P3` covers nice-to-haves and rare edge cases.